**Moving an enrollment to an organization, and deleting one**

Moving a Claude Academy enrollment is something a member does to transfer a course from a personal account to your organization. After the move, it counts toward your organization, which is a condition for the Admin API to list it for a current member. Deletion also follows from the member's action: the enrollment is deleted when they delete their Claude Academy data or delete their Claude account.